Account standing is one of the conditions that can affect a thinking block, which holds Claude's reasoning from an earlier turn. When another account produced a block and that account has since lost its good standing, the Claude API can drop the block. The request does not fail, and the model replies without that reasoning. This holds for requests to Claude Fable and Claude Mythos models, Claude Opus 5.6, Claude Opus 5.5, Claude Opus 5, Claude Sonnet 5.6, Claude Sonnet 5.5, and Claude Haiku 5.5.